**Support desk runbook: four tickets about Sign in with Claude**

Sign in with Claude is a beta service that lets people log in to your product with their Claude account. These replies cover tickets that agents can expect.

*"The Claude button worked when I joined, and now it doesn't."* Two causes are known. Some people in Claude Enterprise organizations can't sign in with Claude, even though they signed up that way earlier, and anyone who has deleted their Claude account loses the option too. Anthropic doesn't tell your app about a deletion, so your records won't show one. Send the customer to the other login method that every account should have. Whether the account then stays open is your product's decision.

*"Please remove my name and email."* Those details are Sign-In Data. Section 2 of the Linked Identity Terms requires you to delete Sign-In Data at the user's request, or within 30 days after their account with you closes, unless law requires you to keep it.

*"My CLI runs on a remote machine over SSH. Can I paste the URL from my browser?"* No. The callback is the redirect that carries the one-time code back after approval, and neither its URL nor a code from it may ever be pasted into an app that waits for the result. Ask the customer to forward the port of the CLI's local redirect URI over SSH.

*"Why can't I sign in from your chatbot?"* The callback can't reach the device that started the sign-in there, so sign-ins must not begin in a chatbot. A web page that recognizes the chatbot's user from something forwardable, such as a token in its URL or a code from the chatbot, isn't an acceptable workaround.